**Q: After going through the Zoom Rivet sample repos, what did the Zoom plugin's Rivet skill actually add to its own guidance?**

Three things came out of that review. The Rivet SDK skill in the partner-built Zoom plugin for Claude (GitHub repository anthropics/knowledge-work-plugins) says it incorporated multi-module port segregation together with webhook endpoint mapping, distinct auth patterns for each module, and operational gotchas for ngrok and for OAuth install that it drew from the samples. The port and endpoint material matches two patterns the validation confirmed: multi-module samples put each module on a unique port, and webhook callbacks need the `/zoom/events` endpoint suffix. The skill lists these under "Useful Additions Incorporated into Skill" in `samples-validation.md`.